Months ago, a developer at an online tutoring company wrote a small proxy that edits every outgoing model request, inserting a caching marker into the body. The tutoring agents run on self-hosted Claude Managed Agents. After an upgrade from 0.16.0, model calls begin failing, though the agent definitions haven't changed.

The proxy is the first place to look. The marker that it inserts is `cache_control`. When upgrading from 0.16.0 or earlier, model calls from the new release to the inference provider can fail if a proxy adds `cache_control` to them.

The remedy is on the proxy side: turn off the behavior that adds `cache_control`. The proxy itself can remain in the path. If it also filters requests to the Claude API, it needs to allow the `anthropic-beta` header and the `thinking.block_binding` field too.